**Client level or call level: placing a tracing setting in Java**

Does a tracing setting apply to a whole client or to a single request? The answer decides where it goes in the Anthropic Java SDK. A tracer provider or content mode covers the client, so it belongs in `OpenTelemetryOptions`, given to `AnthropicOkHttpClient.builder()`. A conversation ID covers one call, so it belongs in `OpenTelemetryRequestOptions`, given to `RequestOptions.builder()`. The method name is `openTelemetry(...)` in both places, with a different options type at each level.

```java
// Call level
var requestOptions = RequestOptions.builder()
    .openTelemetry(OpenTelemetryRequestOptions.builder().conversationId("conv_42").build())
    .build();
```